A developer at a machine shop is reading through Anthropic's Claude for Manufacturing plugin and wants to know whether anything in it deals with reports that sound certain but rest on missing files. The place to look is `shared/absent-is-not-zero.md`, titled "Absent is not zero, and stale is not current." It sits under `plugins/claude-for-manufacturing/` in the GitHub repository anthropics/claude-plugins-official, and it is shared across the whole plugin, whose skills handle work such as quoting make-to-order jobs, writing nonconformances and reporting the morning numbers. The file says its subject is "the single most common way a manufacturing skill produces a confident wrong answer." Before building on it, the developer should note the plugin's status: its README calls it a reference implementation, not actively maintained or monitored, not accepting contributions, and provided as is without warranty.